Agent view is a Claude Code feature that was introduced as a research preview in v2.1.139. It is one terminal screen for all background sessions, which are full Claude Code conversations that keep running without a terminal attached. The screen shows what is running, what needs input, and what is done. It opens from the shell with this command:

```bash
claude agents
```

Because agent view is in research preview, its interface and keyboard shortcuts may change as the feature evolves.